**Models keys in Claude Desktop on third-party (3P)**

The keys under **Models** in the in-app configuration window of Claude Desktop on third-party (3P) control the model picker in both the Claude tab and the Code tab. Through these keys, an administrator makes three decisions: which models the picker offers, which model and effort level every new conversation starts with, and which effort levels users are allowed to choose. Claude Desktop on 3P builds the picker from that configuration.